**How can I tell whether my fallback credit actually went through?**

*I retried a refused Claude request on a second model and passed along the token from the refusal. The call succeeded, but I can't tell if I got the discount.*

Look at `usage.fallback_credit` in the response to the retry. Fallback credit, a beta feature of the Claude Messages API (`fallback-credit-2026-07-01`), makes retrying a refused request on another model cheaper, and the retry's `usage` object reports the outcome. When the credit applied, the status type is `redeemed`:

```json
{
  "usage": {
    "input_tokens": 32,
    "cache_creation_input_tokens": 0,
    "cache_read_input_tokens": 100000,
    "output_tokens": 264,
    "fallback_credit": { "status": { "type": "redeemed" } }
  }
}
```

Note the nesting: the value sits at `usage.fallback_credit.status.type`, so `fallback_credit` is an object and isn't a bare string.